Reading the values in cells, writing formulas, merging data sets, and editing slides can all take place in a single unbroken conversation with Claude, even when the work spans several workbooks and decks. Claude passes context among those files and carries the user's conversation from one open file to the next. Anthropic describes this capability as part of Claude for Excel and Claude for PowerPoint.